Every morning, a customer support lead named Hana opens three windows before she can decide anything: her schedule, her email and her team's chat channels. She copies the urgent items into a note by hand, and the note is often out of date before she finishes it.

The /start skill replaces that routine. It ships with the Productivity plugin for Claude Cowork, and it reads the calendar, inbox and channels and then writes a one-page start-of-day briefing. Hana adds the Productivity plugin and a connector for each tool she wants Claude to use, then runs:

```
/start
```

The result is a single page drawn from all three places. If her admin manages plugins and Productivity isn't available yet, she can ask Claude Cowork for a morning briefing with a plain prompt instead.